**`max_list_cost` set to $5 in the Python SDK**

`max_list_cost`, inside the `budget` argument, holds the spend cap for a Claude Managed Agents (beta) session. Its `amount` counts US cents, so `"500"` means $5. This Python SDK call creates a session with that cap, given an existing `agent` and `environment`:

```python
session = client.beta.sessions.create(
    agent=agent.id,
    environment_id=environment.id,
    budget={
        "type": "limit",
        "max_list_cost": {"amount": "500", "currency": "USD"},
    },
)
```